**We may move from AWS to Azure next year. Can our Claude encryption key move with us?**

*Our plan is to attach an AWS KMS key to Claude Platform now and point Anthropic at an Azure Key Vault key after the migration.*

That plan won't work. With customer-managed encryption keys (CMEK), where Anthropic encrypts certain data at rest using a key held in your own cloud, an attached key can't be replaced with another key, and it can't be removed either. Decide which key service you intend to keep before you attach anything. Retiring the AWS key later is also dangerous: if it's deleted, Anthropic can't recover the data it protects. You can still rotate the attached key, audit its use, and remove Anthropic's access.